**Following one token exchange from discovery to request**

Consider an agent in Claude Managed Agents that needs to read tickets from `https://mcp.example.com/mcp`. Workload authorization grants let it obtain an access token for that MCP server as itself. The feature is in beta, and teams ask for access at https://claude.com/form/workload-authorization-grants.

**Step 1: discovery.** Anthropic locates the token endpoint using the metadata that MCP authorization defines. When the protected resource metadata lists more than one authorization server, the first is used. That server's metadata must include the JWT bearer grant type, and it may also advertise the grant profile. The relevant entries look like this, and the second is optional:

```json
{
  "grant_types_supported": ["urn:ietf:params:oauth:grant-type:jwt-bearer"],
  "authorization_grant_profiles_supported": ["urn:ietf:params:oauth:grant-profile:wag"]
}
```

These values are added to whatever the fields already contain.

**Step 2: the request.** Anthropic posts a form-encoded body, shown here with line breaks for readability:

```http
POST /token HTTP/1.1
Host: auth.example.com
Content-Type: application/x-www-form-urlencoded

grant_type=urn%3Aietf%3Aparams%3Aoauth%3Agrant-type%3Ajwt-bearer
&assertion=eyJhbGciOiJFUzI1NiIs...
&resource=https%3A%2F%2Fmcp.example.com%2Fmcp
&scope=tickets%3Aread
```

The grant, a short-lived JWT identifying the agent and its organization, travels in `assertion`. No client ID or client secret accompanies it. The `resource` value comes from the protected resource metadata. Here `scope` decodes to `tickets:read`, but the parameter might be missing from other requests.

**Step 3: the decision.** The authorization server verifies the grant and, if every check passes, returns an access token.